Priya maintains a small open-source library and got tired of approving git commands one by one, so she wrote a single allow rule with a star in the middle of it. After updating Claude Code, she sees a warning about that rule at startup and wonders what is wrong.

Claude Code 2.1.246 added this warning for Bash allow rules that place a wildcard before the subcommand. The changelog's example is:

```
Bash(git * main)
```

Claude Code warns because a wildcard in that position also matches options inserted before the subcommand.

The same release added an Auto mode tab to `/permissions`. From that tab, Priya can view and edit the auto mode classifier rules.